**Which part of Windsurf's Cascade agent does Claude handle? All of it?**

Windsurf describes a narrower role than that. Anshul Ramachandran of Windsurf said in Anthropic's case study that "Claude powers some of the reasoning and planning parts of Cascade," Cascade being the AI agent that acts as a coding partner in Windsurf's product. He explained the behavior this way: "When a developer is working, Claude looks at everything that's happened in their session and figures out the best next steps, maintaining that full context throughout the conversation." Claude's job, in his account, is to read the session so far and plan what comes next.